Three scope prefixes, `division:`, `group:` and `user:`, all fall under a single product heading in the Zoom plugin's `granular-scopes.md` file, part of the anthropics/knowledge-work-plugins repository. A string such as `division:read:division:admin` sits in the Divisions table, `group:read:group:admin` in the Groups table, and `user:read:user` in the Users table. Together those three endpoint tables make up the product called Zoom User.